Customers keep calling Priya, a service representative at a bicycle importer, to ask where their orders are. She would like help seeing the company's cargo and following a particular load, and her manager asks which Claude add-on has anything for that.

The Flexport plugin, listed in the Claude marketplace, includes two shipment tools: `browse_shipments` and `track_shipment`. They match the listing's statement that Flexport helps users track and browse shipments. The plugin's tool list also contains `list_active_company_users`, which Priya notes for her manager as a third tool outside the groups whose names begin with `network_search_` or `rates_`.

These three are among the 16 tools on the Flexport listing. Priya can get the plugin through the "Add to Claude" option at claude.com/marketplace/plugins/flexport.